Suppose Claude Code took a wrong path three turns ago and the files it edited since then are a tangle. You don't have to fix forward from there. Claude Code does checkpointing automatically, with no setup, and you can return to an earlier point in the conversation with Claude's file changes rolled back as well. The command that does this is `/rewind`.